Three months into a Claude Enterprise rollout at a game studio, the operations lead notices that conversation records are being kept but nobody has opened them. Her fix is a calendar reminder to "have a look sometime."

A record that no one reviews isn't actually a control, so the decision that matters after enabling the Compliance API is who reads it. The Compliance API carries Claude's activity feed events, chat data, and file content. It should be routed to wherever security logs already go: a SIEM, or the central collection point of the company's security tooling, where an owner already reviews what arrives. The studio has such a place and such a person, so the lead sends the Compliance API data there. Claude then becomes one more source in a review process that already exists.